**Where Claude cost figures come from**

A finance analyst closing the month usually starts with a plain question: how many tokens did the organization consume, and what was the bill for them? Anthropic answers that through the Usage and Cost Analytics API, which tracks token usage and costs for the organization. It serves Claude Console organizations and Claude Enterprise organizations alike.

Cost also appears in a second API, in a different setting. The Claude Enterprise Analytics API, which is for Claude Enterprise organizations, returns cost data next to engagement and adoption data: user activity, active-user summaries, and the use of projects, skills and connectors across Claude products such as chat and Claude Code. The two APIs therefore differ in what sits beside the money. One pairs cost with token counts, and the other pairs cost with evidence of how people use Claude.

For a Claude Enterprise organization, one credential reaches both. An Analytics API key is an Enterprise Admin API key with the `read:analytics` scope, which the primary owner creates in claude.ai. It works with the Claude Enterprise Analytics API and with the Usage and Cost Analytics API. A Console Admin API key (`sk-ant-admin01-...`) cannot call the Claude Enterprise Analytics API.

Developers who build against the Claude Enterprise Analytics API find its engagement, adoption and cost endpoints described in the endpoint reference at https://platform.claude.com/docs/en/api/beta/organization/analytics, under the API docs path `api/beta/organization/analytics`. One gap matters before any totals are trusted: when Claude Code is used through Amazon Bedrock, the Claude Enterprise Analytics API returns no Claude Code activity for that usage.